Recipes and oven schedules at a wholesale bakery come from an internal Model Context Protocol (MCP) server. The developer wants an agent that uses those tools and keeps its built-in ones, minus web lookups, and was about to create two agents.

One agent is enough in Claude Managed Agents (beta). Its `tools` array holds the built-in toolset entry followed by one `custom` entry per MCP tool, and the toolset's `configs` switch individual built-ins off. In Python, with `custom_tools` as the list of `custom` declarations:

```python
agent = await client.beta.agents.create(
    name="Bakery planning agent",
    model="claude-opus-5-6",
    tools=[
        {
            "type": "agent_toolset_20260401",
            "configs": [
                {"name": "web_search", "enabled": False},
                {"name": "web_fetch", "enabled": False},
            ],
        },
        *custom_tools,
    ],
)
```

Give each custom entry a `permission_policy`, since the default is `always_allow`. A self-hosted worker then serves the wrapped tools.